A junior developer is completing a comparison spreadsheet of building blocks for a sheet-music library's assistant, which should remember what each orchestra has borrowed before. The template has a HIPAA column for every row. Seeing "not eligible" beside the cross-session memory feature, he asks whether another part of the same agent product would get a different answer.

It wouldn't. Memory stores, the beta Claude Managed Agents feature that lets an agent keep information between sessions, are not eligible for HIPAA. That status applies to all Managed Agents sub-features, so running the agent without a memory store leaves the entry the same.

The neighboring column for zero data retention (ZDR) reads slightly differently: memory stores are not eligible there either, except for self-hosted Managed Agents under Legacy ZDR.